**The tool with no client-side `execute()`**

One tool in the computer-use-best-practices quickstart (Anthropic's claude-quickstarts repository) has no definition under `computer_use/tools/` and no client-side `execute()`, because Anthropic runs it entirely on its side. The client loop still has five jobs. It lists the tool in the `tools` array, extends the system prompt with guidance on timing and on weighing the advice, and prints arriving advice in dim text. It also sends the result blocks back on subsequent turns and adds a brief reminder to a tool result on a schedule of unused turns:

```python
cfg.advisor_reminder_interval
```

This server-side tool is the experimental advisor tool.